**My understanding was that the model only sees the user and assistant text, and that tool calls stay between our worker and our server. Is that right for self-hosted Claude Managed Agents?**

That understanding is mistaken. The tools do run on your side, where workers execute the agent's shell and file tools in your sandboxes. The inputs to those tools and the results they return are part of the conversation, though, and the server sends the conversation so far to your inference provider on every model call. If the agent reads a file with a tool, the tool input and the returned result travel with the model calls that follow. The recipient is the inference provider you configure, which is the Claude API by default.